**Safeguards for an agent that reads strangers' text and then acts**

An email triage agent has to read what outsiders send and still change something afterward. On Claude Managed Agents (beta), you can protect it in three recommended ways. You can put a person in front of every call by setting `always_ask` on the powerful tool. You can move the action into your application, which validates the input and holds the credential, and expose it as one narrow custom tool. Or you can divide the work among three agents so that reading and acting are separate. For the example ticket-reading support agent, the choice is the single custom tool, with no split.